**Q: I want to try the Kotlin weather example for MCP. What can it do, and will it give me a forecast for Berlin?**

Berlin won't work. The Kotlin weather server from the Model Context Protocol (MCP) "Build an MCP server" tutorial gets its data from the US National Weather Service (NWS) API, so only US locations are supported.

It exposes two tools, which are functions that the LLM can call with user approval:

- `get_alerts` takes one required string, `state`, a two-letter US state code such as CA or NY.
- `get_forecast` takes two required numbers, `latitude` and `longitude`.

The server uses MCP protocol version 2025-11-25. Clients that also support that version can connect to it, but clients that support only 2026-07-28 cannot.